To slim stored transcripts, a chess-coaching app filters out any thinking block that looks blank. Some blocks have text and survive while others vanish, and later requests begin failing.

With preserved thinking on the Claude API, for example on Claude Opus 5.5, every thinking block records which block it was produced after. Removing one from the middle leaves a gap that invalidates the blocks beyond it. Filtering only some of the empty-looking ones does exactly that. Those blocks aren't really blank: the `signature` carries encrypted reasoning.

Three omissions are allowed: the oldest blocks, the newest blocks, or the entire set. Given blocks A, B, C and D in separate turns, you could send C and D, or A and B, or none, but not A, C and D. Claude loses whatever reasoning you omit. After leaving a block out, keep it out of all later requests.